Before approving a shared catalog of Claude plugins, a security reviewer asks what automated hardening applies to the list itself, beyond whether its format is correct.

If the catalog uses the `validate-plugins` action from anthropics/claude-plugins-community, the answer is step 11. This step applies hardening rules, called invariants and numbered I1 to I9, to the full marketplace file. They cover the sort order of entries (I1), duplicate names (I2), bounds on descriptions (I3), https-only sources (I4), a required SHA pin for external plugins (I5), a filename that matches the entry (I6), no direct edit of the assembled marketplace file (I7), the existence of vendored paths (I8), and the absence of shell metacharacters (I9).

The reviewer should also look at the `warn-invariants` input. Its default, `"I1 I3 I5 I8"`, treats those four as warnings instead of errors.